On a Helm install of an MCP tunnel stack for Claude Enterprise, `check` is the container to read when a new pod has proxy startup errors, since the pod logs them there. Proxy errors in general, such as `no route for host` or `refused inner TLS handshake`, are written to the proxy's log. Whichever setting you edit to fix one, apply the change afterward.